**Member in two groups with conflicting plugin settings: who wins?**

*Claude Enterprise, organization-owned plugin. One group has `not_available`, another has `auto_install`, and a user is in both. I'd expect the deny to win.*

The opposite happens: this member gets `auto_install`. A plugin can hold one installation setting for each role-based access control group, alongside its organization-wide setting. When a member belongs to one or more groups that hold a setting for the plugin, the most permissive of those applies. The ranking, highest first, is `required`, `auto_install`, `available`, `not_available`.

Members outside every group that holds a setting get the organization-wide value. Deleting a group also strips that group's settings from all plugins, so its setting no longer counts for its former members.